Each of `issuer_url`, `jwks.discovery_base` and `jwks.url` is validated in Workload Identity Federation on Claude Platform when it is a URL Anthropic connects to. The scheme must be `https`, and the port must be `443`, either written out or by default. The host must be a public DNS hostname resolving to public IP addresses, and IP literals are not accepted. A failure returns `400 invalid_request_error`, with the field name leading the message:

```text
issuer_url: url must use https scheme
```